Once backend OAuth calls travel through a Claude Platform MCP tunnel (research preview), the MCP server has to point at the tunnel issuer as its authorization server. It does so by returning `authorization_servers` as `["https://auth.<tunnel-domain>"]` and `resource` as `https://mcp.<tunnel-domain>`, where `<tunnel-domain>` is the domain assigned to your tunnel. The MCP server returns both fields from `/.well-known/oauth-protected-resource`.